**Getting split-pane teammates back in Claude Code**

If agent team teammates keep starting in-process in new Claude Code sessions after you once switched modes, the earlier choice was saved. Picking `in-process` in `/config` writes it to your user settings, and any later session that reads the value from there follows it. Split panes return when you open `/config` in a later session and restore your previous value, which is one of `auto`, `tmux`, or `iterm2`. The row to change is **Teammate mode**, which corresponds to the `teammateMode` setting.